# Worked Example: Managing Parallel Background Sessions in Claude Code

A developer keeps several Claude Code background sessions going across two repositories and wants to check on one of them.

She begins with agent view, the Claude Code view for monitoring and dispatching parallel background sessions. Opening it requires an interactive terminal, so she runs the command in her own shell:

```bash
claude agents
```

Sessions from both repositories appear. To narrow the list, she reopens the view with `--cwd <path>`, which shows only the sessions started under the given directory:

```bash
claude agents --cwd ~/work/billing
```

Before dispatching more work, she considers defaults. Passing `--permission-mode`, `--model`, `--effort`, or `--agent` to `claude agents` sets defaults for the sessions dispatched from it. The command also takes `--settings`, `--add-dir`, `--plugin-dir`, and `--mcp-config`, just as the top-level `claude` command does.

One background session, with the ID `7c5dcf5d`, needs her attention, so she attaches to it in her terminal:

```bash
claude attach 7c5dcf5d
```

On Claude Code v2.1.290 or later she could pass part of the running session's name in place of the ID.

At the end of the day she saves a record for a script. The first command below writes the active sessions as a JSON array. The second also includes background sessions that have completed:

```bash
claude agents --json > active.json
claude agents --json --all > everything.json
```